Withholding the explanation is how a grades 3–5 science lesson begins when it is planned with the `k12-lesson-plan-creation` skill from Anthropic's k12-teacher-skills repository. Students see one specific event that is observable and puzzling, and they say what they notice, what they wonder and which questions need answers before the event can be explained. The class also gets a posted driving question and a prompt that recalls what it figured out last time and asks whether that helps now. The skill's science reference calls this opening phase the Launch Phenomenon.